**Does a reorganization break the lost-badge bot?**

After a reshuffle at a warehouse-robotics maker, the executive who set up the credential for the security bot moves to another role. The bot's maintainer schedules a weekend to reissue it, expecting the old one to fail.

The role change doesn't require that. An Enterprise Admin API key with the `write:members` scope keeps working after the person who created it changes role or leaves the Claude Enterprise organization. The bot's call to the beta sign-out endpoint continues to succeed, here in the Python SDK:

```python
client = anthropic.Anthropic()

user = client.beta.organization.users.sign_out("user_01AbCdEfGhIjKlMnOpQrSt")
```

The reverse also matters: the creator's move doesn't switch the key off. If the team wants it stopped, the key has to be deleted in the **Keys** section of the API settings page in claude.ai, or on the API keys page of admin.claude.com if it isn't listed there.